A graduate student building a research assistant for her chemistry lab has two kinds of material on hand: the assistant's existing stored memory and a pile of past conversations. She asks which of them a memory reorganization job can actually read.

In the Claude API's beta Dreams feature, both kinds are valid inputs. A dream is an asynchronous job that uses past sessions to produce a reorganized version of a memory store, and an input is a source that the dream reads. The type is a union of two forms:

```
BetaDreamInput = BetaDreamMemoryStoreInput or BetaDreamSessionsInput
```

`BetaDreamMemoryStoreInput` stands for a memory store, and `BetaDreamSessionsInput` stands for a set of sessions. Her stored memory fits the first form and her past conversations fit the second. Each single input is one or the other.